In projects that follow the `zoom-meeting-sdk-windows` skill from the partner-built Zoom plugin for Claude, `config.json` is added to the Visual Studio `.vcxproj` project file as a `<None>` item. The item carries a `<CopyToOutputDirectory>` element set to `PreserveNewest`. The file holds `sdk_jwt`, `meeting_number` and `passcode` for the Zoom Meeting SDK for Windows, and the skill's example entry reads:

```xml
<ItemGroup>
  <None Include="config.json">
    <CopyToOutputDirectory>PreserveNewest</CopyToOutputDirectory>
  </None>
</ItemGroup>
```